**A request's path through srt when `filterRequest` is set**

In the Anthropic Sandbox Runtime (srt), `network.filterRequest` is a callback through which library consumers allow or deny proxied requests. The stages around it run as follows.

**At proxy start.** The request-rewriting options are read once, and `updateConfig` does not alter them afterwards.

**When a tunnel is requested.** If `network.refuseOpaqueTunnels` is set, srt turns away whatever the callback could not inspect: every SOCKS CONNECT, and any HTTP CONNECT that carries no TLS or would not be TLS-terminated. Serving HTTPS then requires `tlsTerminate`, CONNECT-carried SSH such as `GIT_SSH_COMMAND` is stopped, and refusals are logged as violations.

**Before the callback.** A `#` and everything after it are cut from the target first, while `%23` remains as data. Under `network.requireHostMatch`, a request gets 421 and a recorded violation when its Host header, TLS server name or absolute-form authority fails to name the host and port it is sent to.

**In the callback.** The second argument offers `requestTarget` as spelled, `normalizedRequestTarget`, and `requestTargetIsAmbiguous`. `request.url` is a parsed URL with dot segments already resolved, so it does not show the spelling. A denial may select its status, 403 by default. An approval may add `removeHeaders`, `setHeaders` and an `onResponse` observer.

**On the way upstream.** The target is sent byte for byte as the client spelled it, on plain HTTP and inside a terminated tunnel, except when `network.ambiguousRequestTarget` is `"normalize"`. Spellings such as `%2F`, `;` parameters, `//` after the first segment, dots in the query and an empty query are not treated as ambiguous.

**On the way back.** Headers named in `network.stripResponseHeaders`, for example `["set-cookie"]`, never reach the sandboxed client. The comparison is case-insensitive and folds `-`, `_` and `.`.